Players in a tabletop-style adventure app talk to a game master powered by Claude Opus 5.5, and campaigns run for weeks. The developer wants old sessions condensed automatically and has sketched a config field called "recap model", hoping to point it at Claude Haiku 5.5.

Automatic condensing is what threshold compaction (beta) provides on the Messages API. With a `compact_20260112` edit in `context_management.edits` and the `compact-2026-01-12` beta header, the API summarizes older context partway through a request once input tokens reach a trigger.

The "recap model" field has nothing to connect to, however. Summarization is done by whichever model the request specifies, and no option selects a different or cheaper one. A request that names `claude-opus-5-5` gets its summary from Claude Opus 5.5. Since `max_tokens` also caps that summary, the developer should leave room for a long one.